The admin panel of a veterinary clinic chain shows why each of its scheduling agent's actions ran or was blocked. Its developer mapped the explanations to a fixed enum that throws an exception on any unlisted value, so one surprise string would take down the panel.

In Claude Managed Agents (beta), tool-use events record the permission check in an `evaluation` object, whose `type` names the permission policy behind the outcome. Under the `auto` policy, a `reason_code` such as `high_risk` or `indeterminate` accompanies `ask` and `deny` outcomes. Clients should tolerate a `type` or `reason_code` that they do not recognize, so the enum needs a fallback. This Python helper reads an event parsed from JSON:

```python
KNOWN = {"always_allow", "always_ask", "auto"}

def policy_label(event):
    policy = event.get("evaluation", {}).get("type")
    return policy if policy in KNOWN else "other"
```

The `.get` call also covers events that have no `evaluation`, such as a call to a tool that is not enabled.